**Q: I approved a blocked command with `r` in Claude Code's `/permissions` screen, hit Esc, and… nothing happened. Shouldn't Claude rerun it?**

It depends on what Claude was doing when you opened the dialog. After you approve an action on the **Recently blocked** tab (the terminal list of actions that auto mode's classifier blocked) with `r` and close it with `Esc`, there are two cases:

- If Claude was idle when you ran `/permissions`, it continues and may retry the action.
- If Claude was still working, wait until it finishes and then send a message to let it retry.

The approval allows a retry but doesn't guarantee one. When no retry follows, name the action in your next message to Claude.